Grace's retail analytics team reaches Claude through Claude Platform on AWS. She has inherited a shell script that sends sales reports to `api.anthropic.com` and needs to repoint it at her team's setup.

The beta Upload File method keeps its `/v1/files` path and form-data body on Claude Platform on AWS, but three things differ in the request. The host includes the AWS region, the bearer token is the AWS-specific key, and an `anthropic-workspace-id` header names the workspace.

```bash
curl https://aws-external-anthropic.$AWS_REGION.api.aws/v1/files \
    -H 'Content-Type: multipart/form-data' \
    -H 'anthropic-version: 2026-10-21' \
    -H "Authorization: Bearer $ANTHROPIC_AWS_API_KEY" \
    -H "anthropic-workspace-id: $ANTHROPIC_AWS_WORKSPACE_ID" \
    -F 'file=@/path/to/file'
```

Grace sets `AWS_REGION`, `ANTHROPIC_AWS_API_KEY` and `ANTHROPIC_AWS_WORKSPACE_ID` in her environment, points `file=@` at the report, and leaves the `Content-Type` and `anthropic-version` headers as the old script had them.